Monday morning, once a week, is the cadence at which the Litigation Counsel Plugin (`litigation-legal`, in Anthropic's claude-for-legal GitHub repository) drafts its status requests to outside counsel. That weekly timing applies only when the command has been scheduled. A user who wants the drafts produced every Monday AM registers the schedule by adding a flag to the status command:

```
/litigation-legal:oc-status --setup-schedule
```